A Claude Cowork user who wants help defining recurring work can let Claude gather the details. Claude begins from an auto-filled prompt, may pose questions with multiple choice responses, and then states the task's name, its schedule, and what it actually does. Clicking "Schedule" confirms it, after which it appears on the **Scheduled tasks** page. To start this guided route, open "Scheduled" in the left sidebar, click "New task" in the upper right, and pick "Create with Claude."